**Telling "null" apart from "left out" in PHP, C#, Rust, Java and Go**

An explicit null and a missing `speed` give different results on a Claude fallback entry: in client-side fallback, null strips `speed` from the retry of a refused request, while omission retries at `"fast"`. To send the null itself, PHP chains `BetaFallbackParam::with(model: $model)->withSpeed(null)` and C# writes `new BetaFallbackParam(model) { Speed = null }`. Rust supplies `Nullable::Null`, Java calls `.speed(Optional.empty())`, and Go sets `ExtraFields: map[string]any{"speed": nil}`.